The Addgene plugin is listed in the Claude marketplace, where its one-line description reads "Search Addgene's catalog of plasmids and viral preps." A user connects an Addgene account to Claude through the plugin and can then search Addgene's catalog for those two kinds of material. Addgene itself is described in the listing as a nonprofit repository.